**Platform Awareness**

Platform Awareness is the second step of Delegation in Claude Academy's AI Fluency for Creative Work course. It sits between Problem Awareness, which is clarity about the problem being solved, and Task Delegation, which assigns the work. The course's reason for including it is that you cannot decide what to hand to a tool you do not understand.